Web fetch domain restrictions are organization-wide lists of allowed or blocked domains. Starting October 20, 2026, admins who kept web fetch on could set them on the **Capabilities** page of the Claude Console, and the `web_fetch` tool in Claude Managed Agents began following them. The agent's own `allowed_domains` or `blocked_domains` list on that tool still counted. A URL had to pass both lists, and so did any URL reached by a redirect.